Corporate Structure & Governance and Ownership Structure are two parts of the initiating-coverage skill's report template in Anthropic's anthropics/financial-services repository. The first covers entity type (C-Corp, PBC, meaning public benefit corporation, and so on), board composition and special governance features, with a governance diagram if applicable. The second is included only if disclosed, and it covers major shareholders and ownership percentages, strategic investors, employee ownership and insider ownership trends.